# Test plan: failure paths of client-side refusal fallback

These cases are for teams that run the Claude SDKs' beta refusal fallback middleware in several languages. The middleware retries a message with `stop_reason: "refusal"` using the entries of a fallback list. A credit token is the fallback credit that a refusal can carry into the retry. Cases 1 to 3 use non-streaming requests and a two-entry list.

**Case 1: the first entry refuses and the second answers.** Expect a message that begins with one `fallback` block per handover, with `usage` taken from the last request. Run it with and without a token, since both are retried. In PHP, expect a block only for a retry that carried a token, along with a filled `usage.iterations`.

**Case 2: both entries refuse.** Expect the last refusal, unchanged.

**Case 3: a retry returns an error.** The assertion depends on the language.

| SDK | Expected behavior |
| --- | --- |
| Python, TypeScript, Java | The error is raised |
| Go, PHP | The error is raised, but a 400 on a retry with a token first causes one resend without the token |
| C# | The next entry runs and the last entry's error is raised. A 400 first causes one resend without the token when the retry had a token and entry fields other than `model` |
| Ruby | The next entry runs, and the refusal is returned if the last entry fails |

**Case 4: callbacks.** In PHP, assert that `onFallback` fires ahead of each retry with the refused message, the entry and its index. It has no default. In TypeScript, let a streamed refusal reach the caller and assert that `onError` gets a `kind` of `no_credit_token`, `chain_exhausted` or `request_failed`. Left unset, `onError` logs the error.